**Q: Am I right that plugin-dev's template for code-generating agents points them to CLAUDE.md for project conventions?**

Yes. The generation agent template in system-prompt-design.md, a reference in the plugin-dev toolkit of Anthropic's claude-plugins-official repository, lists "Follows project conventions (check CLAUDE.md)" as its first quality standard. The output must also include error handling and be well documented and clear, and two placeholder slots let the author add specific quality metrics. The template's output format adds two more requirements for whatever the agent creates: clear, descriptive naming and comprehensive coverage.

```markdown
**Quality Standards:**
- Follows project conventions (check CLAUDE.md)
- [Specific quality metric 1]
- [Specific quality metric 2]
- Includes error handling
- Well-documented and clear
```